A university on Claude Enterprise runs a reporting job that labels each claude.ai project as old-style or new-style. The developer noticed two ID patterns and wrote a check on the first few characters of the ID.

The Compliance API provides a field for this purpose. `is_coordinated` is `true` for a project in the new projects experience, where Claude coordinates related work in one ongoing conversation, and `false` for a classic project, which bundles chats.

The pattern the developer spotted is real: IDs in the new experience start with `chan_` instead of `claude_proj_`. Project IDs should still be treated as opaque strings, meaning values that code stores and passes along without parsing. The job should drop its prefix check and read `is_coordinated` from the project data that the project endpoints return.